Responses that look like refusals can appear when a Claude model is shown a very small token allowance for its task. Setting the allowance lower still, under the documented floor, gets it rejected outright. Both outcomes belong to task budgets on the Claude API, the advisory budget control that is in beta, needs streaming and works on only some current models. A developer who sees refusal-like output after tightening a task budget should consider the budget size as a possible cause.